# Decision guide: what legal-builder-hub checks before interviewing

The `cold-start-interview` skill in the legal-builder-hub plugin (repository anthropics/claude-for-legal) has Claude inspect the user's setup and choose a path.

**What state is the configuration file in?** The file is `~/.claude/plugins/config/claude-for-legal/legal-builder-hub/CLAUDE.md`.

| State | What Claude is told to do |
|---|---|
| It does not exist | Start the interview. |
| It contains `<!-- SETUP PAUSED AT: -->` | Greet the user and offer to resume from that section. |
| It has `[PLACEHOLDER]` markers and no pause comment | Treat the template as never completed, and offer to start fresh or resume where the placeholders begin. |
| It is populated, with neither | Skip, unless `--redo` is given. |

**Is there configuration at the old location?** A populated CLAUDE.md, one with no `[PLACEHOLDER]` markers, may sit at `~/.claude/plugins/cache/claude-for-legal/legal-builder-hub/*/CLAUDE.md`. If it exists there but not at the config path, Claude copies it over and tells the user what was migrated.

**Does the shared company profile exist?** When `~/.claude/plugins/config/claude-for-legal/company-profile.md` is present, Claude reads it and shows a one-line confirmation, which the user can answer with "update" to change the profile. Confirmation skips the company questions and leads straight to the plugin-specific ones.

**Where is the working directory?** In the user's home directory, the install scope check is skipped silently. Inside a project, Claude warns once that the plugin may be project-scoped and so able to read only files in that directory. The user then chooses between continuing, which means moving files into the folder, and pausing to reinstall user-scoped as QUICKSTART.md describes.